Amara, a technical writer, approved a prompt letting Claude read a linked page of release diagrams. A few minutes later she asked about the same page and was prompted again, which made her think the first approval hadn't registered.

It may well have. The page is a Claude Code artifact, a live web page on claude.ai (Pro, Max, Ultra, Team, and Enterprise plans). When Claude Code can't confirm who made an artifact, or can't confirm a cloud session's network setting, it asks before the Artifact tool reads the page. An approval given in that situation covers that one request only, so a later read can bring another prompt.

Auto mode, the permission mode in which a classifier reviews actions, handles this case differently: the classifier can approve or block the read instead of asking Amara.